**Troubleshooting: Claude ignores the previous question in an Anthropic API conversation**

*Symptom.* An application sends "What is quantum computing?" to Claude through the Anthropic API and gets a good answer. It then makes a new request containing only "Write another sentence". The reply has nothing to do with quantum computing and covers some random subject instead.

*Cause.* The Anthropic API and Claude store no messages. A request stands entirely on its own, without memory of the exchanges that came before it. The second request held three words and nothing else, so Claude had no idea what "another sentence" was supposed to follow.

*Check.* Inspect the value passed to the `messages` parameter on the second request. If the list has a single entry with the follow-up text, the earlier exchange was never resent.

*Fix.* Put the whole conversation into the follow-up request. Three messages go to Claude at once: the original user question, Claude's reply marked with the `assistant` role, and the new user message. In Python, with `answer` holding the text of Claude's first reply, the list is:

```python
messages = [
    {"role": "user", "content": "What is quantum computing?"},
    {"role": "assistant", "content": answer},
    {"role": "user", "content": "Write another sentence"},
]
```

*Expected result.* With the complete history in the request, Claude connects "Write another sentence" to the earlier exchange and expands on what it said about quantum computing. Later turns need the same treatment, so the full history goes out with every request.